QSS, which the Zoom plugin for Claude labels "Quality of Service", is one of three kinds of Zoom data listed in the retention notes of the plugin's usage reporting guide. The guide states that QSS data is available for 30 days. The other two entries cover meeting and webinar reports (12 months) and participant reports (1 month after the meeting ends).